**Code walkthrough: a Python marker counter for Claude transcripts**

An engagement census checks whether Claude acts on a scaffold instruction (standing procedural text in an agent's prompt) before anyone edits it. It needs only transcripts you already have. For each instruction, choose a marker for the artifact it demands: plan-file writes, forced reasoning blocks, capped or repeated reads, per-edit suite runs or narration phrases.

This plain Python sketch assumes each saved transcript contains the prompt exactly once:

```python
def census(prompt, transcripts, markers):
    report = {}
    for name, marker in markers.items():
        static = prompt.count(marker)
        corrected = [t.count(marker) - static for t in transcripts]
        engaged = sum(1 for c in corrected if c > 0)
        report[name] = (engaged, len(transcripts))
    return report
```

The subtraction of `static` is the line that matters most. An instruction often spells out its own marker, so a raw count picks up the prompt's text and reports it as model behavior.

Results are kept per instruction because a single prompt can mix obeyed and ignored text. One measured case found a plan-file instruction engaged in 17 of 20 runs, while a forced-reasoning ritual in the same case counted zero everywhere. One total for the whole prompt would have hidden that split.

A corrected count close to zero means the model is disregarding the instruction. Such text is dead weight, yet deleting it will not reduce cost, because it triggers no actions and is nearly free while cached. Counts from your own transcripts may differ from the measured case.